Web search is a server tool of the Claude Messages API, enabled with one entry in `tools`. Claude runs the search on Anthropic's infrastructure, and the cited results come back in the response to that same request. In Python:

```python
client = anthropic.Anthropic()
response = client.messages.create(
    model="claude-opus-5-6",
    max_tokens=4096,
    tools=[{"type": "web_search_20260209", "name": "web_search"}],
    messages=[{"role": "user", "content": "What is the latest on the Mars rover?"}],
)
print(response.content)
```

No second request is needed to deliver search output, because Anthropic performs the search itself.